`ZoomMtg.setZoomJSLib()` and the `webEndpoint` option of `ZoomMtg.init()` together point Client View, the full-page option of the Zoom Meeting SDK for Web, at Zoom for Government (ZFG) endpoints. The Zoom plugin in Anthropic's knowledge-work-plugins repository gives the first call `'https://source.zoomgov.com/{VERSION}/lib'` and `'/av'`, and sets `webEndpoint` to `'www.zoomgov.com'`.

```javascript
ZoomMtg.setZoomJSLib('https://source.zoomgov.com/{VERSION}/lib', '/av');
ZoomMtg.init({
  webEndpoint: 'www.zoomgov.com',
});
```